**Token rotation with the proxy-authorization flags**

`--proxy-authorization-command` and `--proxy-authorization-file` (Claude Code v2.1.238 or later) are evaluated per connection. Each time the Claude Code self-hosted runner's local listener opens a connection to your egress proxy, the runner runs the command or reads the file again and adds the result as the `Proxy-Authorization` header. New connections thus carry a rotated token without a runner restart. Connections that are already open remain usable with the old token until your proxy closes them or the runner exits. Self-hosted environments are in public beta on Team and Enterprise plans.